Months after exporting Access Transparency events from the Activity Feed, a team may want proof that those copies are still committed in its transparency log, the beta append-only record that Anthropic maintains per organization. Writing a verifier from scratch is unnecessary, because Anthropic offers an open-source one. Its `events FILE` mode takes the exported events and proves them against the log's current checkpoint without re-reading the feed. The tool is `axt-verify`, and its code is at https://github.com/anthropics/axt-verify.